**Q: Which npm package do I need to call Claude from TypeScript, and how do I get a fresh project running?**

Anthropic's TypeScript SDK is published on npm as `@anthropic-ai/sdk`. The Claude API quickstart prepares an empty directory like this:

```bash
mkdir claude-quickstart && cd claude-quickstart
npm init -y
npm pkg set type=module
npm install @anthropic-ai/sdk
```

The three npm commands initialize the project, set its `type` to `module`, and add the SDK. Write your program in `quickstart.ts`, importing the client with `import Anthropic from "@anthropic-ai/sdk";`, and execute it with `tsx`:

```bash
npx tsx quickstart.ts
```

Have credentials ready first: either `ANTHROPIC_API_KEY` in your shell or a sign-in through `ant auth login`, the login command of the `ant` CLI.